**Organization settings > Billing** on claude.ai is the starting point for claiming a Claude Team plan's API credits. Only the Primary Owner or an Owner can make the claim. In the **API credits** section, that person chooses the Claude Console organization that will receive the credits and accepts the program terms by linking it. They must also be Admin or Billing in the chosen Console organization.